Adding one tool to a Claude Managed Agents (beta) agent means sending the complete list in the update, existing entries included, because the new array takes the place of the old one instead of merging with it. Emptying a list works by sending `[]` or `null`. The same full-replacement rule governs three array fields on the agent: `tools`, `mcp_servers`, and `skills`.